**I set `max_wait_seconds` on Claude's wait tool. The API times the wait out for me, right?**

No. With async tools on the Claude Messages API, Claude calls the wait tool when it has nothing to do or say until a slow tool's result arrives. `max_wait_seconds` is the longest single wait. The API tells Claude that value, but it measures no timeout, so your own code has to end the wait. Declare the wait tool beside your custom tools, as in this Python list:

```python
tools = [
    {
        "name": "run_tests",
        "description": "Run the test suite of one package. A run takes minutes.",
        "input_schema": {"type": "object", "properties": {"package": {"type": "string"}}, "required": ["package"]},
    },
    {"type": "wait_20261101", "name": "wait", "max_wait_seconds": 600},
]
```

Use the same 600 as the cap in the code that holds the `wait` call.